Getting started with the research preview of local tools for Claude Code cloud sessions takes two switches in a fixed order, as Anthropic described on November 30, 2026. First, "Let your phone and claude.ai start sessions here" has to be enabled. After that, the user opens the Claude desktop app, turns on "Let cloud sessions run commands here in auto mode", and confirms the choice, which allows cloud sessions to run commands on that computer.